**`description` on both agents of a research pair**

`description` is a parameter of `client.beta.agents.create` in Claude Managed Agents (beta), and in the research example it states each agent's role and how to use it. The Python arguments for the worker and the lead are:

```python
# worker: "Web researcher"
description="Fast, low-cost, read-only researcher. Give it one well-scoped question; it searches, reads, and reports findings with sources."

# lead: "Research lead"
description="Plans and synthesizes research. A copy can be spawned to own one large sub-analysis."
```

Both open with the role. The worker's text then names its expected input, and the lead's text says what a spawned copy is for.